An AWS profile that already sits on a Linux or macOS SSH host can start serving Claude Desktop sessions on Amazon Bedrock right after an update, unchanged, if its name matches the configured profile name. For that reason, administrators should review their hosts before updating. No dedicated setting switches this behavior on or off. Signing in with the host's named profile, available in Claude Desktop 7.37095.0 or later, covers each such host permitted by `sshHostAllowlist`.